At a market-research agency, an engineer runs Managed Agents from Python. She wants several agents configured to work together, and her current workaround for finding threads in a particular state is to fetch them and sort through them in her own code. Her project pins the Anthropic Python SDK at 1.12.0.

Version 1.13.0 (2026-10-09) is the release to move to. It added three things to Managed Agents: workflows, multiagent configuration, and thread status filtering. Multiagent configuration matches her first goal, and filtering threads by status addresses her hand-written sorting.

Her colleague who builds the internal adoption dashboard gains from the same upgrade, because 1.13.0 also added types for the Chat and Cowork unified analytics metrics. Raising the pin to 1.13.0 or later covers both of them.